**Q: BigQuery in Claude Tag finally works through our VPC Service Controls perimeter. Should I hang on to the JSON key file, or generate a spare as a backup?**

Do neither. Delete the key file that Google Cloud downloaded to your machine when you created the key, and don't create more keys for the service account. With the ingress rule in place, the perimeter doesn't stop a leaked key for that account: a request authenticated with any of its valid keys passes the rule from any source. The key you uploaded to the Claude Tag BigQuery connector is held by Agent Proxy, which exchanges it for access tokens, and Claude never sees it.